To archive an MCP tunnel certificate through the Claude Admin API, a caller has to say which tunnel and which certificate it means. Both answers go in the URL as strings: the Tunnel's ID fills `tunnel_id`, and the Tunnel Certificate's ID fills `certificate_id`. On the header side, the request can include `anthropic-version`, which is optional, along with `anthropic-beta`. These are the inputs of the beta Archive Tunnel Certificate endpoint, `POST /v1/organizations/tunnels/{tunnel_id}/certificates/{certificate_id}/archive`, now deprecated and superseded by the Claude API's `/v1/tunnels`.